**Case study: an allowlist cleanup that broke an MCP tunnel hours later**

In this hypothetical case, an organization on Claude Enterprise runs an MCP tunnel whose stack reaches Anthropic through a forward proxy, a server that relays outbound traffic. The organization also has a Claude IP allowlist.

*Morning.* An Owner prunes the allowlist and deletes an address that nobody recognizes. It is the forward proxy's egress address, the one that its outbound traffic leaves from. An engineer tests a tool call through the tunnel, sees it succeed, and declares the cleanup harmless.

*Evening.* The tunnel client, `tunnel-client`, makes its next connection and logs `HTTP 403 Forbidden`.

*Why the test passed.* Anthropic checks the address at two moments only: when setup runs and when a tunnel client connects. A client that is already connected feels an allowlist edit at its next connection, and that connection happens within 24 hours. A successful call just after the edit therefore proved nothing about the new list.

*Why that address mattered.* The stack's connections to Anthropic are the only ones that use the forward proxy, and these are the connections on which the address is checked. The allowlist covers connect tokens and setup tokens alike, so a run of the setup component through the same proxy would have failed with 403 too.

*Fix.* An Owner or Primary Owner adds the address back. The same role is responsible for listing the egress address of every cluster, host or forward proxy. The proxy's own rules are a separate matter: the network team has to allow the stack's connections to Anthropic on any forward proxy, whether or not it intercepts TLS.